# Worked example: studying a checkout flow with the user-research skill

Suppose a hypothetical design team wants to rework a checkout flow and follows the `user-research` skill from Anthropic's Design plugin, in the knowledge-work-plugins GitHub repository.

The team first wants to know how shopping behavior unfolds over time. The skill names diary studies as best for that purpose, so the team recruits 10-15 participants and reserves 2-8 weeks. To put numbers on attitudes and preferences, it adds a survey, for which the skill specifies 100+ respondents and 1-2 weeks.

Next come interviews, which follow the skill's five-part guide. A 5-minute Warm-up builds rapport and explains the session. Ten minutes of Context cover the participant's current workflow, and a 20-minute Deep dive explores the specific topic, here checkout. During the 10-minute Reaction the team shows its prototypes. The 5-minute Wrap-up asks whether anything was missed and thanks the participant.

Analysis draws on the skill's four techniques. With affinity mapping, the team groups its observations into themes. Journey mapping lets it visualize the user experience over time. Jobs to be done frames what users are hiring the product to do. Finally, an impact/effort matrix prioritizes the findings.

Two candidate layouts remain, which points to A/B testing, the method the skill considers best for comparing specific design choices. The team schedules 1-4 weeks. It cannot look up a participant count as it did for the diary study and the survey, because the skill ties the A/B sample size to statistical significance instead of a fixed number.